**Briefing: the ShipStatic plugin in the Claude marketplace**

ShipStatic is a plugin listed in the Claude marketplace on claude.com. Its page is at https://claude.com/marketplace/plugins/shipstatic, among the marketplace's plugin listings.

**Purpose.** The listing describes the plugin in one sentence: "Upload your HTML and get a link to share." HTML is the markup language in which web pages are written. By that description, the user supplies HTML, and what comes back is a link that can be passed on to other people. This account of the plugin's function is the listing's own claim.

**Maker.** The credit line reads "Made by ShipStatic". The plugin and its maker therefore carry the same name, and the word ShipStatic can refer to either the product or the party that built it.

**Label.** The listing is marked "Anthropic verified". That label and the maker credit are two separate pieces of information: ShipStatic is named as the one who made the plugin, while Anthropic is named in the verification mark. A reader who sees Anthropic's name on the page should still attribute the plugin itself to ShipStatic.